Before relying on a Claude SDK tool runner to summarize its conversation through on-demand compaction (beta `compact-2026-09-04`), check two parts of its configuration. First, the runner shouldn't already have another kind of compaction: although it omits context management from the compaction request, a compaction edit in `context_management` (`contextManagement` in Java and PHP, `ContextManagement` in C# and Go) blocks it. Second, the task budget travels with that request as configured, and a 400 error results unless you leave unset the field `output_config.task_budget.remaining`.